An automation engineer, Owen, runs a nightly job that removes stale trace feeds from his team's Claude organization. He wants the job to log exactly which feed was removed. His current workaround is to print the ID that the job sent, with no check of the reply.

The reply already holds the confirmation. The Claude API's Delete a Telemetry Destination endpoint (`DELETE /v1/organizations/telemetry_destinations/{destination_id}`), which deletes a place the API sends spans to, returns a `DeletedTelemetryDestination` object. A successful 200 response has this shape:

```json
{
  "telemetry_destination_id": "telemetry_destination_id",
  "type": "telemetry_destination_deleted"
}
```

Owen's job can check that `type` equals `"telemetry_destination_deleted"` and log `telemetry_destination_id`, a string holding the deleted destination's ID in the form `tdst_...`. Reading the destination afterwards is not possible, because deleted destinations can't be read or listed.